Takes are weighed rather than fact-checked, so prompting someone to "verify" an opinion is a category error. That argument explains why a user who asks Claude "what's your read?" or "What do you think about X?" should get no closing list of reflection questions, even if figures appear in the reply: the request was for perspective, not for authoritative claims. The rule comes from discernment-nudge, a skill in Anthropic's GitHub repository anthropics/skills, which describes the opinion request as an easy-to-miss case for skipping its follow-up questions.